A data analyst at a nonprofit wants a complete headcount for a Workspace. She has one page of results from the Claude API and sees that more exist, but she does not know which value to send to get the following page.

The value is already in the reply. In the List Workspace Members response, `last_id` is the last ID in the `data` list, and it can be passed as the `after_id` query parameter to fetch the next page.

```bash
curl "https://api.anthropic.com/v1/organizations/workspaces/$WORKSPACE_ID/members?after_id=$LAST_ID" \
    -H 'anthropic-version: 2026-10-21' \
    -H "Authorization: Bearer $ANTHROPIC_API_KEY"
```

She copies `last_id` into `$LAST_ID`, sends the request, and repeats with the `last_id` of each new response while `has_more` is `true`. The field is a string or null, so her script should check for null before building the next URL.